**Conversation: the data residency settings that would not change**

**New engineer:** I opened `platform.claude.com/data-controls/residency` in the Claude Console and selected our workspace. I expected to pick **Allowed** and **Default** geos under **Inference geo**, then click **Save** and **Confirm**. The menus are disabled.

**Colleague:** Those menus set which geographies model inference may run in, and which one applies when a request names none. Your role might not permit the change. If so, an organization admin has to make it.

**New engineer:** Is the Console the only route?

**Colleague:** The Admin API sets the same two fields, `allowed_inference_geos` and `default_inference_geo`. Both go inside the `data_residency` object of a Create Workspace or Update Workspace request. In an update, whichever field you leave out keeps the value it has.

**New engineer:** Our other workspace is on Claude Models on Google Cloud (Anthropic managed). Both settings are read-only there as well.

**Colleague:** That one has nothing to do with roles. The settings are not configurable on that platform. Each workspace allows all inference geos and uses `"global"` as its default. For US-only inference, you send `inference_geo: "us"` on each request, with a Claude 4.6 or later model. Workspace geo, which covers storage at rest and endpoint processing, is not configurable there either.

**New engineer:** And our Claude Managed Agents sessions on Claude Platform on AWS?

**Colleague:** Managed Agents normally respects the workspace geo configured in the Console. On Claude Platform on AWS, you cannot configure workspace geo, and the sessions run with `"us"`.